`oncall-init` is the one-time setup skill of Anthropic's claude-tag-oncall plugin. Anyone can run it in a team's public oncall / monitoring channel, the standing Slack channel where that team's alerts land. It verifies which tools Claude can reach, learns how the team runs oncall, and shows what it found so a person can confirm it. The confirmed findings are saved as the team's section of the oncall memory, the shared notes that every channel reuses, along with a short note for that channel. To update the setup, the skill is run again.